The TypeScript compiler rejects `response.content[0].text` in an aquarium stocking advisor built on Claude Opus 5.6. The developer considers casting the error away, but the compiler has a point. In the Claude API TypeScript SDK, `response.content` is a discriminated union of block types, and with thinking enabled it holds two kinds. A `thinking` block carries the model's reasoning in `block.thinking`, and a `text` block carries the answer in `block.text`. Checking `block.type` tells the code and the compiler which field exists.

```typescript
let reasoning = "";
let advice = "";

for (const block of response.content) {
  if (block.type === "thinking") {
    reasoning += block.thinking;
  } else if (block.type === "text") {
    advice += block.text;
  }
}
```

On Claude Opus 5.6, `reasoning` stays an empty string unless the request sent `thinking: { type: "adaptive", display: "summarized" }`, because thinking text is omitted by default on that model.